Claude Platform on AWS serves the beta Delete Session endpoint, which permanently deletes a Managed Agents session, at `https://aws-external-anthropic.$AWS_REGION.api.aws/v1/sessions/$SESSION_ID`. The DELETE request carries the headers `anthropic-version: 2026-10-21`, `anthropic-beta: managed-agents-2026-04-01` and `anthropic-workspace-id: $ANTHROPIC_AWS_WORKSPACE_ID`, and the example below signs it with AWS SigV4.

```bash
curl https://aws-external-anthropic.$AWS_REGION.api.aws/v1/sessions/$SESSION_ID \
    -X DELETE \
    -H 'anthropic-version: 2026-10-21' \
    -H 'anthropic-beta: managed-agents-2026-04-01' \
    --aws-sigv4 "aws:amz:$AWS_REGION:aws-external-anthropic" \
    --user "$AWS_ACCESS_KEY_ID:$AWS_SECRET_ACCESS_KEY" \
    -H "x-amz-security-token: $AWS_SESSION_TOKEN" \
    -H "anthropic-workspace-id: $ANTHROPIC_AWS_WORKSPACE_ID"
```